Kofi is about to ship a preview build of a Model Context Protocol (MCP) SDK, and his draft notes say only "early support for the new spec." Meanwhile users keep asking him in chat what works, and he tracks the missing pieces in a private spreadsheet.

MCP's release cycle defines what SDK beta release notes contain: the target specification release, the functionality that is available, the known gaps, and where to report feedback. Kofi's notes should state all four.

His spreadsheet also has a public counterpart, the SDK readiness summary, which is among the items published with each specification release. SDK maintainers work with the release managers to keep it current. It tracks SDK versions, conformance results, gaps, owners, and expected resolution dates, which gives users one place to see what is still missing and who is handling it.